**Q: More of my clients hold private-market investments these days, and keeping track is getting messy. What did iCapital say it contributes to Claude for Financial Advisors?**

iCapital's quote in Anthropic's Claude for Financial Advisors announcement starts from that same trend: as private markets become a larger part of client portfolios, advisors need easier ways to navigate complexity. The company said it combines a comprehensive marketplace with the data and infrastructure to manage specialized investments, and that connecting this data through Claude helps turn investment intelligence into actionable insights. On Anthropic's side, the plugin's Alternative investments brief skill pulls a household's alternative investments from iCapital or Addepar into a meeting-ready summary, shown alongside the rest of the portfolio.